Workspace API keys remain supported in the Claude Console, and Anthropic's changelog describes them as a legacy option. They exist alongside two key types that the Console added, personal keys and service account keys, which act as a user or as a service account with the same permissions as that account.